**`EndConversation` and permission rules**

`EndConversation` is the one Claude Code tool exempt from bare-name removal. Normally a deny rule consisting of only a tool name, such as `Bash`, removes that tool from Claude's context. A deny rule can't remove `EndConversation` as long as any other tool remains. Ask rules, which ordinarily prompt for confirmation when Claude tries to use a tool, never produce a prompt for `EndConversation`.